`/ai-governance-legal:cold-start-interview` is the first command to run in the `ai-governance-legal` plugin from Anthropic's claude-for-legal repository.

```
/ai-governance-legal:cold-start-interview
```

It interviews the user on four points: whether they are an AI builder, a deployer or both; which regulations actually apply; what their use case red lines are; and what a good impact assessment looks like for them. After the interview, it reads the seed documents that the team supplies and learns the team's real positions and house style.